# Reference notes: Claude Code and your repositories

Three changes in Claude Code 2.1.333 and 2.1.334 concern repositories: which review file a local review follows, how a new branch is named, and what happens to scheduled work when a GitHub account is unlinked.

**REVIEW.md in local reviews.** Support for REVIEW.md came to the `/code-review` command in 2.1.333. Two conditions identify the file that local reviews follow: it is the root REVIEW.md, and it is the copy on the repository's default branch.

**Branch names in cloud sessions.** Claude Code on the web runs cloud sessions, which can be started on a repository. From 2.1.334, a new session starts without waiting for a descriptive branch name. If such a name isn't ready, the branch receives a random-word name.

**Scheduled tasks after unlinking.** Also in 2.1.334, Claude Code on the web changed the effect of unlinking a GitHub account on the scheduled tasks tied to its repositories. The outcome depends on the kind of task:

| Scheduled task | Effect of unlinking the GitHub account |
|---|---|
| A member's own task | No longer turned off |
| A task run under Claude's agent identity | Still turned off |

An organization that unlinks an account should therefore expect the tasks run under Claude's agent identity on those repositories to be off, while the unlinking does not turn off members' own tasks.